**Can a mod print a little footer beneath Claude's reply, like elapsed time?**

It can. In a Claude Code mod, a hook on `turn.complete`, the event that fires when Claude finishes everything it does for one prompt, may return an object with a `text` field, such as `{ text: 'Done in 12 seconds' }`. That text appears as a line under the answer. This applies to the main conversation. A subagent's turn fires the same event with `e.agentId` set, so the example passes those on and builds its line from `e.durationMs`:

```javascript
on('turn.complete', async ($, e, next) => {
  if (e.agentId) return next(e)
  return { text: 'Done in ' + Math.round(e.durationMs / 1000) + ' seconds' }
})
```